When an integration needs a report on one Zoom meeting, the Zoom Meetings API offers five GET operations keyed by `{meetingId}`. A participant report comes from `/report/meetings/{meetingId}/participants` (`reportMeetingParticipants`). Poll reports use `/report/meetings/{meetingId}/polls` (`reportMeetingPolls`), the Q&A report uses `/report/meetings/{meetingId}/qa` (`reportMeetingQA`), and the survey report uses `/report/meetings/{meetingId}/survey` (`reportMeetingSurvey`). With no subpath at all, `/report/meetings/{meetingId}` returns meeting detail reports as `reportMeetingDetails`. These names come from the Zoom plugin's `meetings.md` inventory in the anthropics/knowledge-work-plugins repository.

```http
GET https://api.zoom.us/v2/report/meetings/{meetingId}/participants
```